Renaming the stack to fit a team convention doesn't work when you deploy Enterprise Frontier Safeguards (beta) customer-owned storage to Amazon S3 with CloudFormation: the template accepts only one name. The **Connect storage** dialog in the Claude Console provides a deploy command with your values filled in, and it should be run unmodified. You know it worked when the output shows `Successfully created/updated stack` along with the stack's name, which is `anthropic-storage-<RoleDigest>`, where the suffix is a prefilled value of 20 characters.